**Threads, totals and concurrency in a workflow run**

Cost control for dynamic workflows (beta) in self-hosted Claude Managed Agents is easier to understand once it is clear what a run consists of. In a workflow run, the server executes a script that an agent wrote, and the script starts further agents. Each of those agents is a thread of the same session. An agent defined by the script works with the tools, credentials and permission policies of the session's agent.

The defaults are generous: one run may start 1,000 agents and may last about a day. Four controls narrow that.

| Control | Set by | Scope | Effect of using it |
|---|---|---|---|
| Session budget | Client | One session | Limits the cost |
| `workflows.max_agents_per_run` | Operator | Each new run | Smaller runs |
| `workflows.max_live_threads_per_run` | Operator | Each new run | Smaller overrun |
| `workflows.max_live_threads` | Operator | All of a session's runs | Smaller overrun |

The budget comes first, and clients should set one on every session whose agent has workflows. Its amount is given in cents, so "500" means $5. The budget is not an exact ceiling. When a session reaches it, every running agent still completes its current model request, and a run can therefore spend several times a small budget.

That overrun depends on how many agents are working at the same moment, which is what the two live-thread settings restrict. `workflows.max_agents_per_run` answers a different question, namely how many agents a new run may start in total. All three `workflows.*` values are lowered in the server's settings file, and the operator then has to apply the change.